"Agent," as Claude Managed Agents (beta) uses the word, means a persisted configuration with five parts: a model, a system prompt, tools, MCP servers and skills. "Session" means one run that points at that configuration. Traffic on a session flows both ways. Events stream out to the developer's application, and the application sends user messages and tool results in. The Agent is created first, and Sessions are then started against it.